**Finding the session token of a containerized MCP Inspector**

There are two ways to know the session token when the MCP Inspector (the tool for inspecting Model Context Protocol servers) runs from the image `ghcr.io/modelcontextprotocol/inspector`. The first is to look in the container's logs, where the token can be read after startup. The second is to choose the token in advance, so that nothing has to be looked up: add `-e MCP_INSPECTOR_API_TOKEN=<value>` to the `docker run` command, and the Inspector uses that value.